Custom widgets in Claude for iOS (beta on Pro, Max, and Ultra) can't use:

- Claude Docs, including documents and sheets (Google Sheets works)
- Claude Data
- Most finance, health, or fitness apps, such as QuickBooks, TurboTax, Credit Karma, Stripe, and Strava
- Some other connectors that the directory lists under finance or health
- Connectors that start Claude Code sessions

A widget that needs one of these says so, for example "Can't use Stripe." Finance, health, or fitness information can still reach a widget through a connector the user adds, a website, or an email.